**Which beta header values get sent when Terraform manages an Anthropic tunnel certificate, and can I add my own?**

For the `anthropic_beta_tunnel_certificate` resource, the `anthropic-beta` header carries values from three places. The value `mcp-tunnels-2026-06-22` is always sent. The values in the Anthropic provider's own `betas` setting are sent too. Finally, the resource has an optional `betas` argument, a List of String, whose values are sent in addition to those. Use the resource's `betas` list for extra values; `mcp-tunnels-2026-06-22` goes out whether or not you set the argument.